**Q: Can I treat Tool calls (30d) as a count of users or of successful calls? It looks high.**

It is neither. In the Claude developer portal's beta metrics for directory servers, **Tool calls (30d)** is the number of `tools/call` requests Anthropic received for your MCP server in the last 30 days. Because it counts requests, retries add to the total, and so do requests that were turned away for authentication problems. Protocol messages such as `initialize` and `tools/list` are not included. For a count of distinct Claude accounts that called a tool over the same 30 days, read the **Used a tool** card instead.